**My mental model is one model request per user message, plus one per tool result. Can I keep using that to forecast a Claude Managed Agents session with async tools?**

That formula misses a trigger. In Claude Managed Agents (beta), a session created with async tools has the agent make its tool calls from short scripts that it writes, and those scripts give output. Each time a script gives output, the agent can read it in a new model request. A script that outputs several times can therefore lead to several additional requests.

Those requests also carry the definitions of the server's two tools, one for starting scripts and one for waiting, as input tokens. To limit cost, set a session budget in the request that creates the session, because you can't add one later.